The owner of a small guesthouse gets asked for the network password a dozen times a week. He would like a card on each nightstand that gives guests the Wi-Fi, and a sign by the door with a square code that people can scan. His sister, who publishes a local history book, needs one retail code for its back cover.

Barcode Generator, a plugin on the Claude marketplace, does more than full sheets of labels. Its listing names four other things it can make: a Wi-Fi card, a sign with a QR code, a label for a shipping case, and a single UPC, EAN or ISBN code as an SVG file. The Wi-Fi card and the QR sign answer the guesthouse's needs. For the book, the plugin can produce one ISBN code as an SVG.